`entity.data` holds the current details of an attestation on an Open Cybersecurity Schema Framework (OCSF) 1.6.0 event mapped from an Anthropic Compliance API `org_security_control_attestation_updated` activity. `entity.data.status` is the attestation's value, and `entity.data.review_date` is its end date. Two other fields are stored outside it: `previous_status`, the value before the change, goes to `unmapped.previous_status`, and `action` goes to `unmapped.action`. The mapping copies all four fields unchanged.